NumbersGame Ramp, a plugin on the Claude marketplace for reading clients' Ramp spend, is built for accounting firms that serve many clients. A single Numbers Game login covers every client business that the firm connects, so the firm does not need one Numbers Game login per client. The arrangement uses one Ramp entity per company.